Finding out which Zoom Tasks endpoints exist and learning how to orchestrate calls are two different needs, and the partner-built Zoom plugin for Claude assigns them to two places. Orchestration patterns belong to the `examples/` directory of the plugin's rest-api skill, but path names found there should not be treated as canonical. For discovering endpoints and taking inventory of them, the plugin's guidance is to use `skills/rest-api/references/tasks.md` in the anthropics/knowledge-work-plugins repository.